**Plugin marketplaces in Claude Code: what the August 2026 releases changed**

A Claude Code plugin marketplace is a catalog from which plugins are installed. Versions 2.1.221 and 2.1.223 changed the work of the people who govern marketplaces, install from them and publish to them.

Administrators control marketplaces through two managed settings, `strictKnownMarketplaces` for allowing and `blockedMarketplaces` for blocking. Version 2.1.223 (August 6, 2026) added owner wildcard entries to both. An entry of the form `"owner/*"` covers every marketplace repository under one GitHub organization, so a single entry such as `"acme/*"` allows or blocks all of that organization's marketplaces.

Users got a more forgiving install in 2.1.221 (August 4, 2026). `/plugin install` began refreshing a stale marketplace catalog and retrying before it reported a plugin as not found. Plugins installed from `/plugin` also started activating immediately when that was safe, where earlier versions always required `/reload-plugins`. The condition matters: immediate activation was limited to the safe cases, so a reload was not removed from every install.

Authors gained two things in 2.1.221. Plugins began accepting `"."` as a `skills` path, and the validation error for a `SKILL.md` at the root level started suggesting the plugin root. The validation command also gained warnings about names:

```
claude plugin validate
```

It warns when a marketplace name or plugin name would be rejected by Claude Desktop's managed marketplace sync.